All that Lena has is an email address. A QA tester at her meal-kit company can use the playground but now has to manage API keys, and Lena wants to make the change from a script.

The Admin API changes a member's organization role by user ID, so the script first looks up the `user_...` ID. Items from `client.organization.users.list` show `id`, `email` and `role`. In a Claude Console organization, the `developer` role covers the playground plus managing API keys.

```python
client = anthropic.Anthropic()

for user in client.organization.users.list(limit=10):
    if user.email == "user@example.com":
        updated = client.organization.users.update(user.id, role="developer")
        print(updated.id, updated.role)
```

The Python `update` call returns the user, and its `id` and `role` confirm the change. For a Claude Console organization, the role update sends an access token from `ANTHROPIC_AUTH_TOKEN`; unset `ANTHROPIC_API_KEY` first, because a set key is sent in place of the token.